**Q: The MCP server we use hands out OAuth access tokens that expire. Do I have to write a refresh job for my Claude Managed Agents sessions?**

Not if you provide refresh details. In Claude Managed Agents (beta), add an `mcp_oauth` credential to the user's vault, the collection that stores their credentials. This type is meant for MCP servers that use OAuth 2.0. When you include a `refresh` block, Anthropic refreshes the access token on your behalf once it expires.

The field `refresh.token_endpoint_auth.type` says how the refresh call authenticates:

| Value | Meaning |
|---|---|
| `none` | Public client |
| `client_secret_basic` | HTTP Basic authentication with the client secret |
| `client_secret_post` | Client secret in the POST body |

Choose the value that matches how your OAuth client authenticates at its token endpoint.